**Briefing: locking features in the Claude Office add-in with `disabled_features`**

Admins who deploy the Claude Office add-in with the claude-for-msft-365-install plugin can lock features for users through the manifest key `disabled_features`. The value is a comma-separated list of feature slugs in `<domain>.<action>` form:

```bash
disabled_features='skills.authoring'
```

A slug that the add-in does not recognize is ignored, which keeps the setting forward-compatible. Seven slugs are currently enforced: `skills.authoring`, `thumbs`, `addin.access`, `file.upload`, `web_search`, `permission_mode.accept_all_edits` and `permission_mode.dangerously_always_allow`. The effects of the first five follow.

- **`skills.authoring`** stops users from creating, editing and uploading skills. The block covers the create/update tools, `/skillify`, `.skill` upload and drag-drop, and the skill editing UI. Skills provisioned by an admin still run.
- **`thumbs`** turns off response feedback, meaning thumbs up / down and the follow-up prompt.
- **`addin.access`** is a kill switch: the add-in refuses to run. It almost always wants to be limited to certain documents through a `resource`, which is set with access policies (the `access_policies` key).
- **`file.upload`** prevents attaching files to the conversation and is likewise usually scoped by `resource`.
- **`web_search`** removes the native web_search and web_fetch server tools along with the web-search toggle that users see. Without this slug, queries egress to Anthropic's third-party search provider. Code execution is not affected.

To keep a search capability after listing `web_search`, an admin can pair it with `mcp_servers`, the JSON array of customer-hosted MCP servers that the add-in connects to directly, and attach an in-network search tool there. With native search disabled, the attached tool is used in its place.